January 2026 marks the end of the training data for one model in the Claude Fable line, and that model is Claude Fable 5. A user who asks it about an event from April 2026 may not get accurate information, because the event is later than the knowledge cutoff, the term for the date where a Claude model's training data stops.